"Scheduled tasks: hand Claude the work you repeat every week", a webinar that Anthropic and its partner Andela scheduled for Dec 22, 2026, ends its learning outline with "What to take home". Two items are listed there: ready-made prompts, and a one-week challenge in which attendees schedule their first task. A scheduled task is recurring work that Claude runs on a schedule.